**`MAX_TOTAL_SUBTASKS` and `MAX_CONCURRENT`**

`MAX_TOTAL_SUBTASKS` caps how many subtasks one call to the custom Workflow fan-out tool may queue in the Claude API orchestration-mode example (Anthropic Python SDK, `claude-opus-5-6`). `run_workflow` keeps the first that many and drops the rest. `MAX_CONCURRENT`, set to 10, is a separate limit on how many subagents run at once. When subtasks are dropped, the tool result (`joined`) begins with a note giving the count, so the model can resubmit them.

```python
subtasks = all_subtasks[:MAX_TOTAL_SUBTASKS]
dropped = len(all_subtasks) - len(subtasks)
# ... run the waves and build `joined` ...
if dropped > 0:
    joined = (
        f"(note: {dropped} subtasks beyond MAX_TOTAL_SUBTASKS={MAX_TOTAL_SUBTASKS} were not "
        "run; rerun them in a follow-up Workflow call)\n\n" + joined
    )
```